Claude, Anthropic's large language model, can summarize legal documents so that key information is pulled out and legal research moves faster. Typical applications include reviewing contracts, preparing for litigation, and handling regulatory work. Developers who want a worked starting point can open the summarization recipe in the Claude Cookbook, located at https://platform.claude.com/cookbook/capabilities-summarization-guide, which contains an example implementation of legal summarization built on Claude.